**Rotating an MCP tunnel's CA without downtime**

Replacing the certificate authority (CA) of a Claude Platform MCP tunnel (research preview) does not have to interrupt service, because an old and a new CA certificate can both be active on the tunnel at once. Two is the ceiling for active CA certificates per tunnel. Registering the new one is an upload to the Tunnels REST API, made with `POST /v1/tunnels/{tunnel_id}/certificates`, where `{tunnel_id}` identifies the tunnel.